**Allowed tools and the `tools` array**

Allowed tools and the `tools` array do different jobs in the Claude Agent SDK. Adding a custom tool to your allowed tools (`allowedTools` in TypeScript, `allowed_tools` in Python) pre-approves its calls; list it by its fully qualified name, `mcp__{server_name}__{tool_name}`, such as `mcp__weather__get_temperature`. Passing a `tools` array that lists only the built-in tools you want removes the other built-ins from Claude's context.